A credit analyst at a regional bank has two jobs this week. She needs reported fundamentals from a borrower's regulatory filings, and she needs a picture of the borrower's market data and business relationships. She uses Claude for financial analysis and assumed any connected data source would cover both jobs equally well.

Claude's financial integrations provide different kinds of data. Daloopa focuses on SEC filings and fundamentals, so it fits the filing work. Kensho offers comprehensive S&P Global market data and business relationships, so it fits the second job.

In practice, she names the integration in each prompt. For the filing numbers she begins with "Using Daloopa, retrieve...", and for the market and relationship questions she directs Claude to Kensho. Matching each request to the source that holds that type of data keeps her from spending time asking for data a source doesn't offer.